Whether an OAuth client can store a secret decides if it needs Proof Key for Code Exchange (PKCE). A backend server or a traditional web app holds secrets server-side, counts as a confidential client, and may treat PKCE as optional. A mobile app, desktop app or single-page app (SPA) runs on the client side with no ability to store secrets, which makes it a public client for which PKCE is required. This division comes from the PKCE guide in the OAuth skill of the Zoom plugin in Anthropic's anthropics/knowledge-work-plugins repository.